**Can my OpenTelemetry traces from the Ruby client show what category a refusal fell into?**

Yes. Anthropic Ruby SDK 2.21.0, released on 2026-12-14, added the refusal category to the client's OpenTelemetry spans, the units that make up a trace. Upgrade to 2.21.0 or later to get the category on those spans.

Two other additions in the same release are unrelated to tracing but easy to miss. Project tag keys gained `allow_on_chats_and_sessions`, and the SDK's API support began reporting automatic approvals of spend-limit increases.